Most days, a sheet-music publisher only needs Claude to count pages and pull text from PDF catalogs. Advanced jobs and form filling come up occasionally. The developer is unsure what belongs in the main instruction file.

Anthropic's PDF example for Agent Skills draws the line clearly. The main file, `pdf/SKILL.md`, keeps an overview and a Python quick start that uses `pypdf`:

```python
from pypdf import PdfReader, PdfWriter
# Read a PDF
reader = PdfReader("document.pdf")
print(f"Pages: {len(reader.pages)}")
# Extract text
text = ""
for page in reader.pages:
    text += page.extract_text()
```

Everything else is reached through two pointers in the overview. Claude is sent to `./reference.md` for advanced features, JavaScript libraries and detailed examples, and to `./forms.md` when a PDF form needs filling. Claude loads those bundled files only when needed, so the publisher's routine catalog work can rely on the main file alone.